**Send to review** is the button that confirms a logo change on a live Linked billing app (Claude Platform OAuth, beta). It appears in a dialog box that opens after you upload or remove the logo on the app's **Appearance** tab in the Claude Console. If you cancel the dialog box instead of clicking the button, the logo doesn't change.